Write access to the repository decides who can ask Claude for a review by commenting on a GitHub pull request. A contributor without it can't start one that way. The restriction belongs to Code Review, offered on Team and Enterprise plans, and it covers comment commands, which are requests such as `@claude review` typed into a pull request comment.